**Q: Why does it matter to Semgrep that Claude is available through Amazon Bedrock?**

The reason lies with its customers. According to Anthropic's case study, Semgrep frequently works with customers in industries that have strict data governance requirements. Amazon Bedrock provides a secure way to access foundation models like Claude within private environments, such as an organization's Amazon Virtual Private Cloud (VPC).

Semgrep co-founder Drew Dennison put it this way: "Security and privacy are non-negotiable for us and our customers." He added: "The ability to access Claude through Amazon Bedrock—within a secure, compliant setup—gives us the flexibility we need without compromising on performance."